**Q: What do I need in place before pointing Claude Code at Bedrock? Is the AWS CLI mandatory?**

Three things are required before you configure Claude Code with Amazon Bedrock. You need an AWS account that has Amazon Bedrock access enabled, access within Amazon Bedrock to the Claude models you want (Claude Sonnet 4.6, for example), and appropriate IAM permissions, meaning the AWS permissions attached to your identity or role.

The AWS CLI is optional. Install and configure it only if you have no other mechanism for getting credentials. A machine that already supplies them, such as through an Amazon EC2 instance profile, has such a mechanism.